The board-minutes skill in Anthropic's corporate-legal plugin, found in the claude-for-legal GitHub repository, lists five trigger phrases in its description: "board minutes", "draft minutes", "upcoming board meeting", "committee minutes" and "written consent". A trigger is what brings the skill into use. Besides those phrases, the description names one more trigger, which is calendar detection of an upcoming board or committee event.